**While mocking Claude API responses for tests, I noticed an `x-should-retry` header. If it disagrees with the status code, which one does the Python SDK obey?**

The header wins. Whenever a response carries `x-should-retry`, with the value `true` or `false`, the Anthropic Python SDK follows it instead of the HTTP status. A 429 is normally retried, but a 429 sent with `x-should-retry: false` is not. In the other direction, `x-should-retry: true` asks for a retry even where the status alone wouldn't.

Only when the header is absent does the status decide, and the retried statuses are 408, 409, 429 and 5xx. Your mocks should cover both header values and the no-header case. The retry count comes from `max_retries`, which defaults to 2.